Reads through the Claude Enterprise Plugins API mostly leave no trace on the Compliance API Activity Feed. Fetching a plugin, its installation settings or its shares goes unrecorded. The single exception is downloading a member-owned plugin's archive, and even there an entry may be missing because the record is not guaranteed. When it is logged, the event is `claude_plugin_archive_accessed`.